**Programmatic tool calling retention**

Programmatic tool calling in the Claude Messages API uses `/v1/messages` with the `code_execution` tool. It is built on code execution containers, and its data is retained for up to 30 days. The feature is not eligible for zero data retention, under Legacy ZDR or the beta Enterprise Frontier Safeguards ZDR, and it is not eligible for HIPAA readiness.